**Q: OK, Agent Battle setup finished and told me to open something in my browser. What do I actually do now, and where do I turn if it falls over later?**

Once setup for the Agent Battle workshop (anthropics/cwc-workshops) succeeds, open `http://localhost:8088/view` in a browser. That page is your Minecraft bot's camera.

Next, open `my_agent.py` and find the block that begins like this:

```python
AGENT = dict(...)
```

That block is the part of the file you edit during the workshop. The `/cwc-setup` Claude Code command has Claude point you to it, and Claude leaves the editing to you.

If anything breaks afterwards, type `/cwc-fix`. The setup command instructs Claude to tell you that it is standing by and that `/cwc-fix` is what to type.